**Q: I've worked with generated SDKs before, and I assume any fix I hand-write in anthropic-sdk-typescript gets wiped out the next time the generator runs. Is that how it goes?**

That isn't what happens in this repository. Most of the Anthropic SDK for TypeScript is generated code, meaning that a tool called the generator produces it, but the repository's CONTRIBUTING.md says that modifications to the code "will be persisted between generations." Your hand-written patch is kept. The risk is a different one: manual modifications may result in merge conflicts between the manual patches and the changes that come from the generator.